After a Claude API client deletes an organization webhook endpoint, the response tells it what happened and to which endpoint: `type` reads `webhook_endpoint_deleted` every time, and `webhook_endpoint_id` gives the ID of the removed endpoint. The object carrying these fields is called `BetaDeletedOrganizationWebhookEndpoint`. It comes from `DELETE /v1/organizations/webhooks/{webhook_endpoint_id}`, the Delete Organization Webhook Endpoint method, which is in beta and needs the header `anthropic-beta: webhooks-2026-10-07`.